**Q: OK, I pressed `←`, my session went to the background and agent view opened. What are my options from here?**

You have three in Claude Code:

* **Open a session:** select any row and press `Enter`.
* **Undo the switch:** press `Esc` to go back to the conversation you just left. If `Still starting` appears, give it a moment and press `Esc` again.
* **Leave:** press `Ctrl+C` twice to exit to your shell.

`Esc` catches people out, because when agent view is launched with `claude agents` it returns to the shell. After backgrounding a session with `←`, it returns to that conversation instead. Agent view is in research preview, so these keys may change.